Since a new release of the Anthropic Terraform provider may break an existing configuration while the provider is in beta, a project records which version it uses. It commits the lock file, `.terraform.lock.hcl`, and it adds a version constraint in the root module. That constraint should match the newest minor version on the Terraform Registry, with `version = "~> 0.3.0"` as the pattern. It sits next to `source = "anthropics/anthropic"` in the root's `required_providers` entry.